The live-ops leads at a mobile game studio want to run Claude's settings for their outage channel themselves, so the infrastructure engineer plans to delete the channel's block from the Terraform repository. Destroying that resource would remove the channel from Claude Tag for good, along with its settings, sessions and memory.

Claude Tag is Claude in Slack, and Anthropic's Terraform provider manages it through the Claude Tag API (beta, Claude Enterprise organizations only). To hand the channel over intact, the engineer swaps the resource block for a `removed` block with `destroy = false`:

```hcl
removed {
  from = anthropic_beta_claude_tag_slack_channel.incidents

  lifecycle {
    destroy = false
  }
}
```

After `terraform apply`, Terraform no longer manages the channel, and the channel stays in Claude Tag. Any `anthropic_beta_claude_tag_bundle_target` resources for the channel need the same kind of block before the apply, or their Bundles are detached.